**Q: I'm new to the Zoom Video SDK and my browser console keeps filling up with CORS 531 errors for some Zoom logging address. Did I break my video session?**

Probably not. If the address is `log-external-gateway.zoom.us`, the Video SDK web troubleshooting guide in the partner-built Zoom plugin describes exactly this symptom: console spam with CORS 531 errors. The guide says the impact is usually telemetry-only, meaning it concerns Zoom's telemetry requests, and that it does not block the core session or media. In its list of common issues, the same guide attributes CORS errors to that host to COOP/COEP headers blocking telemetry. Those are the server headers it tells you to add for SharedArrayBuffer:

```
Cross-Origin-Opener-Policy: same-origin
Cross-Origin-Embedder-Policy: require-corp
```